Work with a headless, open-source spreadsheet calculation engine in TypeScript, known as HyperFormula or by its short form HF, has a dedicated Claude skill. A user who brings up the engine by either its full name or its abbreviation is one example of when the skill should be used. In the Claude marketplace plugin Handsontable Skills, that skill is named `hyperformula`.